# How to list the threads of a Managed Agents session on Amazon Bedrock with curl

Claude Managed Agents, a beta API, groups the work of a session into threads: one primary thread plus any child threads spawned later. On Amazon Bedrock, the List Session Threads endpoint returns them.

**Step 1: Build the URL.** Send a `GET` request to `/anthropic/v1/sessions/{session_id}/threads`. The only path parameter is `session_id`, a string that identifies the session whose threads you want.

**Step 2: Set the shell variables.** The command below reads `AWS_REGION`, `SESSION_ID`, `AWS_ACCESS_KEY_ID`, `AWS_SECRET_ACCESS_KEY` and `AWS_SESSION_TOKEN`.

**Step 3: Add the Anthropic headers.** Two headers are accepted, and both are optional. `anthropic-version` takes a string, and `anthropic-beta` takes an array of AnthropicBeta values. Anthropic's reference request uses `2026-10-21` for the first and `managed-agents-2026-04-01` for the second.

**Step 4: Sign and send.** The request is signed with AWS Signature Version 4 (SigV4), which curl performs through `--aws-sigv4`:

```bash
curl https://bedrock.$AWS_REGION.amazonaws.com/anthropic/v1/sessions/$SESSION_ID/threads \
    -H 'anthropic-version: 2026-10-21' \
    -H 'anthropic-beta: managed-agents-2026-04-01' \
    --aws-sigv4 "aws:amz:$AWS_REGION:bedrock" \
    --user "$AWS_ACCESS_KEY_ID:$AWS_SECRET_ACCESS_KEY" \
    -H "x-amz-security-token: $AWS_SESSION_TOKEN"
```

The region appears twice, once in the host name and once in the signing string. The access key ID and secret key travel through `--user`, separated by a colon, while the session token goes in the `x-amz-security-token` header.

**Step 5: Read the result.** A 200 response holds `data`, an array of `BetaManagedAgentsBedrockSessionThread` objects. The primary thread comes first, and the children follow in the order in which they were spawned.